**Q: Hi! Our agent consults a vendored library in `/workspace/vendor` and sometimes "fixes" it, which we really don't want. Is there a lock for one directory? We use the TypeScript SDK with a self-hosted Claude Managed Agents environment.**

There is one for the file tools. Put `/workspace/vendor` in `readOnlyRoots`, an option of `AgentToolContext`, the execution context that defines the working directory and path policy for tool calls. The `write` and `edit` tools then refuse any path under that directory. The same option is `read_only_roots` in Python and `ReadOnlyRoots` in Go.

It isn't a complete lock, though. The confinement is a guardrail for the file tools, not a sandbox, and it does not constrain `bash`. A shell command that modifies a vendored file is not stopped by `readOnlyRoots`. Managed Agents, including self-hosted workers, is a beta feature.